`expansion-play` is a sales skill in the Humantic AI plugin for Claude that deals with existing customers. It finds what else the customer should be buying, who to raise it with, and when. The skill does this after checking that the current deployment is demonstrably working. It is meant for a seller or account manager who is working on an upsell.